Ambiguity in brand materials is meant to be brought to the user's attention in Tribe AI's Brand Voice plugin for Claude Cowork: anything ambiguous is to be raised as an open question, accompanied by an agent recommendation. Confidence is scored per section of the guidelines, and the user is to be shown key findings and offered next steps. These are steps four through six of the seven that `/brand-voice:generate-guidelines` instructs Claude to carry out.